**How to archive a compromised MCP tunnel and revoke its tokens (Claude Enterprise Owner)**

An Owner or Primary Owner begins here while the engineer who runs the tunnel stack begins by saving logs. Archiving cannot be undone, and you will add the connectors again later with new URLs.

1. **Confirm that archiving is needed.** When an Owner's account is the only thing that could be compromised, check each tunnel before you act. Archive only a tunnel with an unknown certificate or token. If there is none, tell the engineer and stop.
2. **Archive.** Unless the tunnel is archived already, open **Organization settings > Tunnels** (claude.ai/admin-settings/tunnels), open the tunnel's three-dot menu and select **Archive**. Its connections close. Tell the engineer.
3. **Check each tunnel if required.** Do this before continuing when an Owner's account could also be compromised, and secure that account first. Do it also when a cluster or host could be exposed and the tunnel's page showed "Use connect tokens for this tunnel" or a **Beta token**. For a tunnel on a release before 3.0.0, ask your Anthropic account team for the check, and do not revoke any certificate until then.
4. **Revoke the tokens.** Archiving leaves them unrevoked. On the **Tunnels** page, change **Status** to **All**, open the archived tunnel, and revoke every entry under **Setup tokens** and **Connect tokens**. Let the engineer know of any failed revoke. Skip this step if the tunnel's banner said "This is a beta tunnel."